**Running `claude-opus-5-5` with strict mode. Is the grammar built from only the loaded tools, or from everything I send?**

From everything you send. On Claude 5.5 and earlier models, the Claude API builds the strict mode grammar from the full list of tools in the request, and that list includes tools marked `defer_loading: true`, which stay out of context until tool search discovers them.

The practical result is that pairing `defer_loading` with strict mode doesn't make the API recompile the grammar on those models. A deferred tool was already part of the list the grammar came from. This behavior is specific to Claude 5.5 and earlier models, so don't assume it carries over if you move to a later one.